Priya, a second-year law student in a housing clinic, has her issues laid out for an eviction case but wonders where to record her sense of what helps and hurts the client, and what she still doesn't know. She doesn't want those impressions tangled into the legal reasoning for each issue.

The memo skill in the legal-clinic plugin of Anthropic's claude-for-legal GitHub repository gives them their own place. When she runs `/legal-clinic:memo`, the skill has Claude frame each issue as a question and scaffold it in IRAC form (Issue, Rule, Application, Conclusion). Step 3 of the workflow then tells Claude to add a separate section after the IRAC blocks covering three things: strengths, weaknesses and open questions. Priya therefore finds the issue-by-issue scaffold first, followed by a case-wide view of apparent strengths, apparent weaknesses, and what the memo cannot answer without more information.